# Decision guide: matching a study need to a Solvely feature

Solvely.ai offers an all-in-one learning companion built on Claude. Anthropic's case study on the company describes several features, each suited to a different situation.

**Stuck on a homework problem?** "Study Mode" goes through the solution one step at a time, as a tutor would. It is meant for understanding the method rather than just checking a final answer.

**Struggling with an abstract idea?** Interactive learning visualizations, generated in real time by Claude Sonnet, let a student manipulate variables. Changing input values to shift supply-demand curves is one example.

**Reviewing material?** Solvely uses Claude to produce study guides, flashcards, and quizzes in gamified form. Immediate feedback and playful interaction replace passive memorization.

**Writing a paper?** The writing and research support helps with research, paper formatting, and proper citations.

**Facing an exam?** Test preparation is personalized, adapting to the student's learning style and knowledge gaps so that testing strategies and subject mastery improve.

**Studying social science or the humanities?** The tone of the tutor matters here, in the view of Dr. Nick Yuan, Solvely's co-founder and AI Lead. He called Claude's communication style "super important" for these subjects because their questions require helping students understand concepts "in a more humanized way." Speaking of Claude without naming a version, he said it feels personalized, whereas some other models, though rigorous, feel more like a chatbot. Claude's language capabilities were what first drew Solvely to it.